Two checks disagree on the laptop of a developer building repair-quote summaries for an auto shop. Her curl test runs on her `ant` CLI login, but her Python SDK script, started after she loaded that login into the shell, keeps using an old key exported long ago.

Both results follow the rules. When `ANTHROPIC_API_KEY` and `ANTHROPIC_AUTH_TOKEN` are both set, the API key wins over the token. The key therefore has to be unset before she evaluates the `--env` output:

```sh
unset ANTHROPIC_API_KEY
set -a; eval "$(ant auth print-credentials --env)"; set +a
python my_script.py
```

Her curl call to the Claude API was unaffected because its header came from `ant auth print-credentials --access-token`. That command always reads the named or active profile (the saved login), and an exported `ANTHROPIC_API_KEY` doesn't override what it prints.